An async tool call that was running during compaction at a token threshold needs careful handling on the Claude API. Editing or removing it afterward is one cause of the error that includes `The block is bound to a different conversation`. Leave the call and its latest result as they are in `messages`, which the C# and Go SDKs name `Messages`. Results that come later go in new blocks.